Claude Code versions before v2.1.281 didn't read `AGENTS.md` in every session. Some sessions, such as those on Amazon Bedrock or those with telemetry disabled, read `CLAUDE.md` files only, even though direct `AGENTS.md` reading had been available since v2.1.277. On those versions, update Claude Code. You can also hand Claude the file by importing it from a `CLAUDE.md` placed next to it:

```markdown
@AGENTS.md
```